# Review comments on a draft Claude Code cheat sheet

A teammate submitted this cheat sheet of Claude Code slash commands:

```
/cost      separate command from /usage, learn both
/app       opens the Desktop app with a fresh session, works everywhere
/feedback  sends comments instantly, no confirmation
/fast      only between turns; use freely in -p scripts
/debug     analyzes logs from the start of the session
```

**Line 1.** `/cost` is an alias for `/usage`, so there is one command with two names. Merge the entries.

**Line 2.** `/app` is the alias of `/desktop`, and it continues the *current* session in the Claude Code Desktop app. "Works everywhere" is also wrong, because there are requirements for supported platforms, sign-ins, and minimum versions.

**Line 3.** `/feedback [report]` sends product feedback about Claude Code through the same dialog that `/bug` opens. The consent step, the sending rules, and the mid-turn behavior all match `/bug`. You pick how much session history to include and confirm on a consent screen before anything is sent.

**Line 4.** Both halves need fixing. `/fast [on|off]` toggles fast mode, and it does so while Claude is working too. In non-interactive mode with `-p`, its availability is limited.

**Line 5.** Debug logging is off by default. Unless the session was started with `claude --debug`, the `/debug` skill begins capturing logs at the moment you run it, and it troubleshoots by reading that session debug log. Mention the optional description, which focuses the analysis, as in `/debug edits fail after changing directories`.